An e-book publisher's assistant converts manuscripts on a separate server. The server announces "conversion done", the app passes that to Claude as the outcome, and a minute later a file-size report arrives. The developer wants to forward the report under the same call.

Async tools on the Messages API don't allow that. The conversion call was answered with a `tool_result` marked `status: "running"`, and late results with the same `tool_use_id` could follow only until the final one. After the final result, the application sends nothing more for the call and drops whatever output arrives.

When the trailing report matters, the order changes. The app sends "conversion done, size report still running" as a late result with `status: "running"`, which leaves the call open, and makes the size report the final result. Each such update costs a request and a response from Claude.